**Q: I've always left the caret in front of my dependency versions. For `@zoom/appssdk` in a production app, the caret is the safest choice, right?**

No. The migration guide in the Zoom plugin's zoom-apps-sdk skill (in anthropics/knowledge-work-plugins) rates the caret form as the riskiest of its three pinning strategies for `@zoom/appssdk` in package.json. Exact pinning, written `"0.16.26"`, has the lowest risk and is meant for production apps and cases where stability is critical. Patch pinning, written `"~0.16.26"`, carries low risk and suits most apps. Minor pinning, written `"^0.16.26"`, carries medium risk and is intended for active development. For a production Zoom App, the guide therefore points to the exact version with no prefix.